`GET /v1/compliance/apps/sessions/remote/{session_id}/messages` returns one transcript: that of a single Cowork session started on claude.ai web or mobile. The endpoint belongs to Anthropic's Compliance API, where it has been offered in beta to Claude Enterprise organizations since the August 3, 2026 announcement.

```
GET /v1/compliance/apps/sessions/remote/{session_id}/messages
```

The `{session_id}` segment of the path identifies which session's transcript is returned. Its companion endpoint, `GET /v1/compliance/apps/sessions/remote`, lists the sessions.